Users in a Claude Team or Enterprise organization find their skills in Customize > Skills, where personal skills, skills shared with them and organization skills each have a section. Someone looking through that list should be able to tell what an owner-provisioned skill does without opening it to preview its contents. A name such as "Quarterly sales report formatter" conveys a purpose right away, whereas "Skill 2" conveys nothing. Owners achieve this quick recognition by giving every provisioned skill a clear, descriptive name.